A marketing director keeps drafting headlines saying the product outpaces a rival, and the company's counsel wants an automated first pass on ad copy that reflects house rules on such statements.

Those rules are captured in Part 3 of the cold-start-interview skill, the setup interview for the product-legal plugin in Anthropic's claude-for-legal repository. Claude asks counsel who reviews marketing copy: product counsel or a separate marketing legal function. It asks whether comparative claims such as "faster than X" are allowed, discouraged or banned. It also asks for the substantiation standard, meaning whether claims need data before they ship or whether "we think so" is okay.

The substantiation standard and the comparative-claims posture feed the plugin's `/marketing-claims-review` skill and drive how that skill flags marketing copy. Counsel's answers in Part 3 therefore shape how the director's headlines get flagged.